**Decision guide: where to send an MCP-related security finding under the anthropics/claude-ai-mcp policy**

The security policy of the anthropics/claude-ai-mcp GitHub repository sorts problems by the component they affect. MCP is the Model Context Protocol. These questions follow the policy's sorting.

*Is the flaw in the MCP protocol specification itself?* The policy marks this as out of scope. Such issues go to the modelcontextprotocol/specification repository at https://github.com/modelcontextprotocol/specification.

*Does the flaw lie in a third-party MCP server?* That is also out of scope, and the policy says to report it to the maintainer of that server.

*Is it a general Claude.ai security issue with no connection to MCP?* The policy puts this category on its out-of-scope list as well. That entry, unlike the two before it, names no destination.

*Does it match one of the in-scope categories?* The issues that the policy says should be reported include these:

- Vulnerabilities in Claude.ai's MCP Connector
- Authentication or authorization bypass in MCP integrations
- Data exposure through MCP tools or resources

For a vulnerability of this kind, the reporter uses Anthropic's responsible disclosure program at https://www.anthropic.com/responsible-disclosure. Opening a public GitHub issue about a security vulnerability is what the policy asks people not to do.